**`ToolConfig` (TypeScript Agent SDK)**

`ToolConfig` is the TypeScript Agent SDK type that configures the behavior of built-in tools. Its field `askUserQuestion.previewFormat` takes `"markdown"` or `"html"`. Setting it does two things: it opts into the `preview` field on the options of the `AskUserQuestion` tool, and it sets the content format of that field. Claude emits no previews when `previewFormat` is unset.

```typescript
type ToolConfig = {
  askUserQuestion?: {
    previewFormat?: "markdown" | "html";
  };
};
```